**Questions and Answers: Joe Tustin on Claude at Cyera**

Joe Tustin is Principal Technologist for Applied AI at the cybersecurity company Cyera. His views below come from Anthropic's case study of Cyera's Claude Enterprise deployment.

*How does he evaluate models?*
"I test as many models as possible," Tustin said. He looks at how each one keeps the thread through a task and how it handles crossroads: "does it take the distraction bait or evaluate when to stop?" His assessment of Claude, given without a version name, was that it holds context, follows instructions and has been consistent as his daily driver.

*Why does he care about knowledge cutoffs?*
Tustin said cutoff dates do not get talked about enough, and he claimed that Claude Opus 5 had the most recent training data of any major model. When a model already knows about a recent API change or a new library version, he argued, the user skips the step of explaining it, avoiding delays, wasted time and wasted tokens.

*What is "Cyera on Cyera"?*
It is Tustin's name for how the company resolved access questions for its Claude Cowork rollout. Cyera pointed its own platform at Snowflake to map who could reach which tables and then re-scoped permissions where needed. Its research across 2.4 million workers found that employees typically access only 4% of the data granted to them, whereas agents can use anything their permissions allow.

*What time saving did he cite?*
He pointed to marketing, where Asana tickets were once reviewed in a weekly meeting lasting an hour or more. Every team member now has an Asana agent. Gatekeepers flag a missing Figma file or URL before a ticket is submitted, and the review lead's agent polls the others. "It saved her maybe 12 hours a week," Tustin said.